The "Quick Probes" section of the Zoom plugin's Meeting SDK Electron runbook, in Anthropic's knowledge-work-plugins repository, lists three fast tests. The first checks that initialization and authentication succeed before a join/start attempt is made. The second checks that the join/start flow completes once on the target platform without stale state. The third checks that the core media controls for audio, video and share respond to expected events.